**Q: How can I tell through Asana's API whether a workspace is really an organization, and how do I see who is in it?**

Fetch the single workspace with `GET /workspaces/{workspace_gid}` and look at its `is_organization` field, which distinguishes an organization from a bare workspace. For membership, `GET /workspaces/{workspace_gid}/users` lists the members of that workspace. If you don't yet have a workspace's `gid` (the string key that identifies an Asana object), start with `GET /workspaces`, which lists the workspaces and organizations the caller belongs to. All three Asana REST API calls are described in the endpoint reference of the asana-api skill in Anthropic's anthropics/claude-tag-plugins repository.